With both models set to `medium` effort on Anthropic's internal agentic-coding benchmark of repository tasks, one came in at less than two thirds of the other's cost per attempt. The more expensive one was Claude Fable 5.2, measured in just one run at that level. The less expensive one was Claude Opus 5.5, for which `medium` is the default effort.